The decision memo from the trade-study-report skill in Claude for Manufacturing is the document that gets read in the review and defended afterward. It has five sections. Recommendation names the chosen option. Reasoning explains why it was chosen. Sensitivity finding reports whether the result is stable or fragile. Ruled-out options gives each losing option with its specific cause. Residual risks lists what the recommended option still carries even after winning.